Before building a new invoicing feature, Gabriel, a solo founder, wants to see what rival products currently offer. He also needs working examples for a library whose documentation is thin. Both jobs mean searching the web, and he wants a tool for that alongside Claude Code.

Exa MCP is the listed fit. The claude-automation-recommender skill, which ships in the claude-code-setup plugin of anthropics/claude-plugins-official, places it under the AI & ML heading of its MCP reference and describes it as best for "web search and research." MCP is the Model Context Protocol, whose servers connect Claude to external tools and services.

The reference recommends Exa MCP for research tasks (finding current information), competitive analysis (market research) and documentation gaps (finding examples). Gabriel's look at rivals is the second case, and his thinly documented library is the third.